# Worked example: a first day with PR Steward and Renovate

Maya's team uses PR Steward, the Claude Code feature that attempts to fix failing checks, in a github.com repository. They have just merged the repository's first `steward:` block, listing `renovate[bot]`, into `.claude/skills/steward/SKILL.md` on the default branch, and **Steward** is set to **On**.

**The test.** Because the block is new, Maya allows up to an hour after it lands. She then picks an open Renovate pull request that isn't a draft and has auto-merge off, and comments `@claude steward` from her account, which has write access. The `claude-pr-steward-watching` label appears, along with a comment headed **Claude PR Steward**.

**The backlog.** Two other Renovate pull requests were open before PR Steward was turned on for the bot, and it doesn't start on them by itself. It can start after Renovate's next push. Maya comments `@claude steward` on the urgent one to start sooner. Had the team listed `github-actions[bot]`, its pull requests would need that comment as well, since PR Steward doesn't start on them by itself.

**The spending.** Each listed bot's pull request has its own spending limit. Suppose $4 of it remains on the urgent pull request and the repository's spend cap is higher than that. The next session starts with $4, the lower amount. The organization's limits apply too. Since this repository runs Code Review after every push, PR Steward's pushes can also start reviews that have their own cost.

**The stop.** The pull request reaches its limit, so PR Steward stops and leaves a comment saying so. Spend can pass the limit before the stop happens. Maya, having write access, starts PR Steward again, and it gets the full limit.